**Questions from an admin review of Claude Tag Bundle repositories**

These answers concern the Claude Tag API, a beta for Claude Enterprise organizations only. A Claude Tag Bundle can give Claude GitHub access wherever it is attached in Slack, through a write access list (`repositories`) and a read-only list (`read_only_repositories`).

*We limit manual changes. Does that freeze the two lists?*
It doesn't. A Bundle's repository lists have no lock, and people can still edit them in claude.ai with that limit in place.

*My script granted `acme/api`, and a colleague removed it in claude.ai an hour afterward. Which state holds?*
Your colleague's. The later change wins, whether it came through the API or through claude.ai. The reverse order works the same way: had your update arrived second, the list that you sent would have replaced the edited one, dropping any entry that you left out.

*Can I export both lists and call that the Bundle's complete GitHub access?*
No, the lists aren't a full audit. A Bundle can hold access that they omit, such as to the repositories of a personal account, and this remains possible even when both lists come back empty.

*Is every Enterprise organization able to add a repository to a Bundle?*
Some aren't. Adding is unavailable to organizations with restricted changes, a category that includes those storing data outside the US. The same restriction blocks one way of narrowing access: replacing an `owner/*` entry, which covers every repository that Claude's GitHub App reaches in that GitHub organization, with a list of repositories to keep counts as adding those repositories.

*Does read-only always mean that Claude can't write?*
Claude can still write to a read-only repository in any channel where another Bundle grants write access.